**Q: The platform gave an estimated position value and a "NAV Date", but no NAV. Where does alts-brief put those?**

Under the table, not in the NAV column. The alts-brief skill in Anthropic's Claude for Financial Advisors plugin does not substitute a figure returned under a different name for a column's metric, such as an estimated position value for net asset value (NAV) or a purchase amount for Commitment. The figure goes on that fund's line under the position table, with the platform's own name for it and the date the platform gives, while the column stays "not available". A "NAV Date" beside an estimated position value dates only that value. It is neither a NAV's as-of date nor the row's As-of Date.